Security practices and terms differ in source from one provider to the next, so a Claude API developer who plans to use two outside tool servers should examine both providers separately, and should do it before either is connected. A server that the developer does not trust should stay unconnected. This guidance covers every remote MCP server, the name for a company-deployed server that offers services and tools over the MCP protocol and is reached with the Anthropic MCP connector API.